**`PreToolUse` decision precedence in Claude Code**

`PreToolUse` hooks in Claude Code run before a tool call, and more than one of them can return a `permissionDecision` for the same call. When those decisions differ, the precedence is `deny` > `defer` > `ask` > `allow`. As an example, if one hook returns `"allow"` and another returns `"ask"`, the `"ask"` decision wins, and a `"deny"` from any hook outranks the other three values.